**Supervisor still on the old version after a Claude Code update**

After Claude Code updates, the supervisor that runs background sessions for agent view (research preview) may not have restarted into the new version yet, leaving it on a different version than the `claude` command in the shell. Running `claude daemon stop --any` picks up the new version. To find out whether this mismatch exists, look for a warning that shows the two versions in the output of `claude daemon status`.